A consultancy wrote a tool that installs and refreshes the CRM keys Claude uses in Slack, and it's about to roll the tool out to a second client. This client's organization stores its data outside the US, and the developer expects the same script to run there unchanged.

The rollout needs a check first. The tool relies on the Claude Tag API (beta, limited to Claude Enterprise organizations) to manage credentials in a Claude Tag Bundle, which holds secrets for outside services. Some organizations can't add or update credentials. They are described as organizations with restricted changes, and the group includes those that store data outside the US. For this client, neither the install step nor the refresh step is available, because rotating a secret is itself an update.